**New to Linked billing on the Claude API. What do I link first?**

A test customer. Linked billing is the beta Claude Platform OAuth feature in which a customer approves your app and their Claude organization pays for that usage at its own rates. Anthropic's guide, "Link and bill a customer," covers linking a customer and billing requests to them, and it begins with a test customer: https://platform.claude.com/docs/en/manage-claude/oauth-apps/linked-billing/link-and-bill-a-customer

Only requests that send `billing_policy` need the beta header, `user-profiles-billing-2026-10-01`. Removing the test user who approved a connection from your app's **Test users** list ends that connection without emailing the customer. Because the feature is prerelease, its endpoints, parameters, and behavior can change, and it might not be suitable for production use.